A civic-tech tool loads years of city council minutes into one chat so that reporters can question them. One session falls into a cycle: the follow-up fails, the tool resends everything, gets an answer, and the next follow-up fails in the same way.

The tool uses message threads, a beta Messages API feature (header `message-threads-2026-08-12`) that stores a conversation on a best-effort basis. Resending the full conversation in a new create request, called a replay, is the normal response to a 404 with the error code `thread_not_found`. When a continue request returns `thread_not_found` again right after a replay, the API may be unable to store that conversation, and a very large one is an example.

The handler should recognize this pattern and send that conversation without the `thread` field. Each request is then an ordinary `POST /v1/messages` call with the full `messages`, `system` and `tools`.